**Q: I skimmed the Zoom plugin's Diagnostic Page Pattern example, and my impression is that camera, mic and speaker all fall back to "default" if nothing turns up. Have I got that right?**

Not quite: only the camera and microphone have that fallback, and the speaker has none. The example, which belongs to the probe-sdk skill of the Zoom plugin in Anthropic's knowledge-work-plugins repository, takes the result of the Zoom Probe SDK call `prober.requestMediaDevices()` and searches `devices.devices` for the first entry of each `kind`:

```javascript
const cameraId = devices.devices?.find((d) => d.kind === "videoinput")?.deviceId || "default";
const micId = devices.devices?.find((d) => d.kind === "audioinput")?.deviceId || "default";
const speakerId = devices.devices?.find((d) => d.kind === "audiooutput")?.deviceId;
```

The kind `"videoinput"` selects the camera, `"audioinput"` the microphone and `"audiooutput"` the speaker. The first two lines end in `|| "default"`, and the speaker line does not.